Sending a file to a Model Context Protocol (MCP) server and saving a file that it sends back is now possible, with a condition: the server has to be one of the HTTP servers among the user's managed MCP servers. Anthropic announced this two-way handling of files for Claude Desktop on third-party, abbreviated 3P.